**One tag push, two registries**

A developer who ships an MCP server as an npm package can release to both npm and the MCP Registry (currently in preview) by pushing a single version tag. Tests run first and the build follows. The package then goes to npm with `npm publish`, using an `NPM_TOKEN` secret, and only afterward does the `mcp-publisher` command-line tool publish the server to the MCP Registry with `./mcp-publisher publish`. This sequence is the example GitHub Actions workflow "Publish to MCP Registry", kept in `.github/workflows/publish-mcp.yml`. Its MCP Registry steps are identical for every package type.